**What are all the ways to get `invalid_scope` from Claude Platform OAuth, and is my authorization code still good afterward?**

The pushed authorization request (PAR) and token endpoints return `invalid_scope` for three reasons:

1. The scope you requested isn't allowed for your app.
2. You refreshed a billing connection (one approved with `billing:attribution`) and included a `scope` parameter. A refresh of such a connection must not send `scope`.
3. `billing:attribution` was removed from your app.

The third case is the one to watch for your code. If `billing:attribution` was removed and you attempt a code exchange, the exchange fails and also uses up the authorization code, so you can't send that code again. Claude Platform OAuth is a Beta Service, and these rules can change.